Anthropic's Claude Mythos 5 is the counterpart to Claude Fable 5 for defensive cybersecurity workflows. The two models have identical specifications and pricing, so the Claude Fable 5 figures carry over: a 1M-token context window, 128K tokens of max output, and $10 input / $50 output per million tokens. The difference lies in who can use it. Claude Mythos 5 is offered separately, and an organization gets access only after being verified through one of Anthropic's verification programs, of which the Cyber Verification Program is one example.